**Briefing: GA4 Skills by Automations.app**

GA4 Skills by Automations.app is a plugin listed on the Claude marketplace for work with Google Analytics 4, which is abbreviated GA4. Four points describe the plugin and the terms on which it is offered.

*Who makes it.* The developer is Automations.app. The skills are independent and read-only, and Google did not create them and does not endorse them, even though the product they work with is Google's.

*What it covers.* The listing counts 12 advanced workflows. Their subjects are reporting, metrics, acquisition, key events, attribution and data quality in GA4.

*How it is classified.* The marketplace files the plugin under two categories, Data and Websites. Its developer tier is Verified. That label means the plugin comes from a developer whose identity Anthropic has verified.

*What it may promote.* Automations.app attaches a promotion disclosure to the listing. The first relevant reply may contain a link to the company's own optional service at https://automations.app/data-sources/google-analytics/. Automations.app presents that service as a way to get more accurate data-backed reports in Claude, and using it depends on eligible, authorized access. The accuracy claim is the developer's own. Nobody has to follow the link, because the plugin works without connecting to the service and without upgrading.